**Why CI logs show no warning about invalid MCP config**

A CI runner or SDK host that captures stderr from `claude -p` gets no warning about skipped `--mcp-config` entries, and the same holds when stderr is redirected. In those cases Claude Code has a single place to report them: `mcp_server_errors` in the `system/init` event of the `stream-json` output. Running the command by hand in a terminal behaves differently. There, stderr shows a startup message with per-entry reasons, introduced by a line such as:

```
Warning: 1 MCP server skipped due to invalid config:
```